**Q: So I've ended up with two separate raw files from my Zoom meeting capture on Windows, one video and one audio. How do I get them into a single MP4?**

Pass both files to one ffmpeg command, each with its own format flags in front of its `-i`. The zoom-meeting-sdk-windows skill in the partner-built Zoom plugin (anthropics/knowledge-work-plugins) shows this for captures from the Zoom Meeting SDK for Windows:

```cmd
ffmpeg -video_size 1280x720 -pixel_format yuv420p -f rawvideo -i output.yuv ^
       -f s16le -ar 32000 -ac 1 -i audio.pcm ^
       -c:v libx264 -c:a aac -shortest output.mp4
```

The first line describes the raw YUV video, with 1280x720 as an example size. The second describes the raw PCM audio as 16-bit, 32kHz mono. The last line, `-c:v libx264 -c:a aac -shortest output.mp4`, sets the encoders and names the output.